Job descriptions at a recruiting startup are drafted by a Python worker on ECS. The worker already runs under an IAM role, and the team wants that role to be how it signs in to the Claude API.

Workload Identity Federation does this by exchanging an AWS-signed token. The Anthropic Python SDK accepts `WorkloadIdentityCredentials`, which combines a token-fetching function with the IDs of the federation rule, organization, service account and workspace:

```python
import os

import anthropic
import boto3
from anthropic import WorkloadIdentityCredentials


def get_sts_web_identity_token() -> str:
    sts = boto3.client("sts", region_name="us-east-1")
    resp = sts.get_web_identity_token(
        Audience=["https://api.anthropic.com"],
        SigningAlgorithm="RS256",
        DurationSeconds=300,
    )
    return resp["WebIdentityToken"]


client = anthropic.Anthropic(
    credentials=WorkloadIdentityCredentials(
        identity_token_provider=get_sts_web_identity_token,
        federation_rule_id=os.environ["ANTHROPIC_FEDERATION_RULE_ID"],
        organization_id=os.environ["ANTHROPIC_ORGANIZATION_ID"],
        service_account_id=os.environ["ANTHROPIC_SERVICE_ACCOUNT_ID"],
        workspace_id=os.environ.get("ANTHROPIC_WORKSPACE_ID"),
    ),
)

message = client.messages.create(
    model="claude-opus-5-6",
    max_tokens=1024,
    messages=[{"role": "user", "content": "Draft a posting for a warehouse lead."}],
)
```

Once built, the client is used normally, as the `claude-opus-5-6` request shows. The workspace ID is read with `os.environ.get`, and the other three IDs by direct lookup.